An architecture firm wants its monthly export of Cowork cloud sessions split by client engagement. Today, staff type a billing code into their first prompt, and a script searches each transcript for it.

Session tags cover this. In eligible Claude Enterprise organizations, users can set tags, such as a cost code, on a remote session (one that runs in the cloud) that they own and that isn't in a project. The Compliance API returns them in a `tags` object from both remote session endpoints: `GET /v1/compliance/apps/sessions/remote`, which lists session metadata, and `GET /v1/compliance/apps/sessions/remote/{session_id}/messages`, which returns one transcript. The object has the same format as a chat's `tags` object. A tagged list entry includes:

```json
"tags": {
  "cost_code": "CC-4410"
}
```

The firm's script can read the code from the list without opening transcripts. It needs a Compliance Access Key with the `read:compliance_user_data` scope.